Get Workspace Member, a beta organization endpoint in the Claude API, shows a JSON object with four fields in its example 200 response. They are `type`, whose value there is `"workspace_member"`, along with `user_id`, `workspace_id` and `workspace_role`:

```json
{
  "type": "workspace_member",
  "user_id": "user_01WxYzAbCdEfGhJkMnPqRsTu",
  "workspace_id": "wrkspc_01AbCdEfGhJkLmNpQrStUvWx",
  "workspace_role": "workspace_admin"
}
```